**Which argument on `sessions.create()` takes the rubric? I tried `rubric` and `outcome`.**

Neither belongs there. In Claude Managed Agents (beta), an outcome (a task graded against a rubric) is not a session-create field, so keep `outcome`, `rubric` and `description` off `sessions.create()`. Outcomes are always sent as a `user.define_outcome` event.

In the Python SDK, create a normal session with `client.beta.sessions.create(...)`, then call `client.beta.sessions.events.send(...)` with an event whose `type` is `user.define_outcome` and which carries the `description` and `rubric`. For a single round trip, place that same event in the session's `initial_events` array at creation. It is still an event in that form, and one without a `rubric` rejects the whole create with a 400.